**Why Anthropic revisits its terms**

*Why does Anthropic go back over its terms at all? Has it given a reason?*

It has. Anthropic says it reviews its policies and terms to ensure that it is providing the highest level of protection and clarity for its users. The company gave this reason when it explained the changes to its Consumer Terms of Service that took effect on May 1, 2024. That update is an example of the clarity goal: it clarified how users who purchased a subscription via an app can pay for and manage their subscription to Anthropic's consumer services, such as Claude Pro. Anthropic also encouraged users to read the updated terms in full.